# Customer side and agent side of a Zoom Cobrowse session, compared

A collaborative browsing session built with the Zoom Cobrowse SDK has two participants, a customer and an agent. The get-started guide in the Zoom plugin (part of Anthropic's `knowledge-work-plugins` repository) wires them up in different ways.

| | Customer | Agent |
|---|---|---|
| `role_type` value in a JWT | 1 | 2 |
| How it is embedded | Script tag loading `https://cobrowse.zoom.us/sdk.js` | An iframe |
| Part in the session | Starts it | Joins it |
| Use of the PIN | Is shown `session.pin` | PIN appears in the iframe URL |

The `role_type` field belongs to the JWT (JSON Web Token) payload and states which role the participant holds.

On the customer's page, the example fetches a JWT from the site's own token server, constructs the SDK object with the SDK Key and that token, and starts the session:

```javascript
const token = await fetch('/api/cobrowse-token').then(r => r.json());

const cobrowse = new ZoomCobrowse({
  sdkKey: 'YOUR_SDK_KEY',
  token: token.jwt
});

const session = await cobrowse.startSession();
alert(`Your session PIN: ${session.pin}`);
```

The agent view in the example is markup alone:

```html
<iframe
  src="https://cobrowse.zoom.us/agent?pin={PIN}"
  allow="camera; microphone"
></iframe>
```

The PIN links the two halves. It arrives as a property of the session object that `startSession()` returns, it is displayed to the customer, and it fills the `{PIN}` placeholder in the agent's URL. The iframe's `allow` attribute names the camera and the microphone.